**We run one Zoom Meeting SDK Web build on Netlify and another on Google App Engine. How does each one send the headers for SharedArrayBuffer?**

Both send the same two cross-origin isolation headers, which the shared-memory API SharedArrayBuffer needs, but from different files. The partner-built Zoom plugin in Anthropic's knowledge-work-plugins repository shows each. On Netlify, create a `_headers` file in your publish directory and list the headers under the path `/*`:

```
/*
  Cross-Origin-Opener-Policy: same-origin
  Cross-Origin-Embedder-Policy: require-corp
```

On Google App Engine, put them under a handler's `http_headers` in `app.yaml`:

```yaml
handlers:
  - url: /.*
    static_files: index.html
    upload: index.html
    http_headers:
      Cross-Origin-Opener-Policy: same-origin
      Cross-Origin-Embedder-Policy: require-corp
```